**Decision guide: which Claude API feature trims which kind of bulky input?**

Identify where the input tokens come from, then pick the matching remedy.

| Origin of the bulk | Remedy |
|---|---|
| Full-resolution images or PDFs | Downscale before sending |
| Fetched web pages | Dynamic filtering in the web fetch tool |
| Chained tool calls with disposable intermediates | Programmatic tool calling |
| User input of unknown size | Token-counting endpoint as a gate |

**Are you sending images or PDFs?** Vision tokens follow pixel area, at about one per 28×28 patch, regardless of how much information the picture holds. Choose the resolution that the task requires; 1280×720 is a safe default and keeps an image near 1,200 tokens.

**Does the agent read the web?** Dynamic filtering stops page boilerplate from reaching the context, so those tokens are not carried as input.

**Does one tool call feed the next?** If the middle results have no value of their own, programmatic tool calling fits: code makes the calls and passes only the filtered outcome to Claude. The documented result on agentic search benchmarks is 24% fewer input tokens with a higher score.

**Can users send arbitrarily large input?** Count its tokens at ingestion. Oversize payloads are then truncated, summarized or routed to the Files API.

**How do you measure the request afterwards?** The answer depends on whether server tools are present, because the token-counting endpoint rejects them. For a request that includes one, such as tool search, send it with `max_tokens: 1` and read the billed input from the response. That check is a paid model call, although a tiny one.